One response from the Claude API may contain more than one tool call, and the client then has multiple results to return. How those results are formatted affects whether such calls continue to work, since formatting rules apply to them. A developer who doesn't want multiple calls per response can turn the behavior off. Anthropic calls this feature parallel tool use.